**We keep revising our agent in Claude Managed Agents. How do I control whether a new session gets the newest revision or a specific one we tested?**

The form of the `agent` parameter decides it. Agents are versioned objects. If you pass a plain ID string such as `"agent_abc123"`, the session uses the agent's latest version. If you pass an object of the shape `{type: "agent", id, version}`, the session is pinned to the version you name. Both forms in the TypeScript SDK:

```ts
// Latest version
await client.beta.sessions.create({
  agent: "agent_abc123",
  environment_id: environmentId,
});

// Pinned version
await client.beta.sessions.create({
  agent: { type: "agent", id: agent.id, version: agent.version },
  environment_id: environmentId,
});
```

For sessions that must run the revision you tested, record that version and use the pinned object.